**$2,000 a day is far above our budget. What can an admin adjust?**

*Small team, self-hosted Claude Managed Agents. Knowing that risk detection halts at two grand doesn't help much when we'd like to spend a fraction of that. What lever do we have?*

Narrow the set of agents under review. An administrator can select fewer agents for risk detection to review, and that is the way to reduce spend. It works alongside the daily limit, which stops checks at $2,000 USD at list prices. Each review is a Claude Haiku 5.5 call billed by your server's inference provider, so fewer reviews mean fewer billed calls. After changing the selection, wait for a daily check to finish, then open the **Risk detection** page, where administrators see the last completed check's cost.